**My channel server definitely sent the permission verdict, there's no error anywhere, and Claude Code ignored it. Why?**

One cause to check is a wrong ID. When your server emits `notifications/claude/channel/permission` with a `request_id` that matches no open request, Claude Code drops the verdict silently, and the local terminal dialog remains open. A reply can have the right format, such as `yes` plus five letters, and still carry an ID that Claude Code isn't waiting on.

Compare the ID in the reply with the `request_id` your handler received in `notifications/claude/channel/permission_request`, and make sure you lowercase it before sending. The terminal dialog can still be answered directly. Claude Code channels are in research preview.